A developer who copies an `x-api-key` example from Claude Platform's Admin API and points it at a service-account or federation endpoint is using the wrong kind of credential. Those URLs share the `/v1/organizations` prefix with the rest of the Admin API, but they take only an OAuth bearer token with the `org:admin` scope. Workload Identity Federation management does not work with an Admin API key.